**Why the first apply's values matter**

Keep the values from your first Terraform apply when you set up a Google Cloud bucket for Claude Platform's customer-owned storage (Enterprise Frontier Safeguards, beta), because passing them again resolves two errors. A mistaken `organization_id` in that first run is a different matter: make no changes, and get in touch with your Anthropic account team. The errors in question read "organization_id differs from the value that Terraform's state keeps" and "Instance cannot be destroyed."